**Which Entra registration gets the MCP server URL**

A developer whose MCP server fails as a Claude connector with the Microsoft Entra ID error `AADSTS9010010` resolves it by registering the server's URL in the Microsoft Entra admin center. A tenant may hold two registrations for this setup, one for the OAuth client and one for the API being protected. Opening the client registration is the wrong choice. The URL that Claude sends as its `resource` value has to go on the registration representing the protected API, that is, the API app registration.